`minLength` and `maxLength` are accepted by the Claude API in a structured outputs schema, but the API doesn't enforce them. The fragment below causes no error, and it doesn't guarantee the length of the returned string. An application that depends on string lengths has to check them in its own code. Some structured outputs rules and limits differ on Claude 5.5 and earlier models.

```json
{ "type": "string", "minLength": 3, "maxLength": 80 }
```